# Design note: conventions for adopting the Anthropic PHP SDK

This note records one team's conventions for calling the Claude API from a PHP service, with the SDK behavior behind each one.

## Runtime and dependencies

Deployment targets run PHP 8.1.0 or higher, the minimum that the SDK requires. Composer installs the SDK along with Guzzle, its recommended HTTP client:

```bash
composer require "anthropic-ai/sdk" "guzzlehttp/guzzle:^7"
```

## Credentials

The type of key decides whether an extra header is needed. A personal or service account key scoped to the organization calls for the workspace ID in the `anthropic-workspace-id` request header. Before a service ships, its owner checks whether the key falls into that category. Workload Identity Federation is another available authentication option.

## Argument style

We write arguments by name, for example `maxTokens: 1024`. The library specifies optional arguments through named parameters, and a parameter that has a default value must be set by name, so positional passing isn't an option for those.

## Constructing value objects

Value objects are SDK classes that hold data, such as `Base64ImageSource`. The SDK offers two ways to initialize them:

- The static `with` constructor takes named parameters: `Base64ImageSource::with(data: 'U3RhaW5sZXNzIHJvY2tz', ...)`. The dots stand for the remaining named arguments.
- The builder starts from a new instance and calls a method on it: `(new Base64ImageSource())->withData('U3RhaW5sZXNzIHJvY2tz')`.

New code uses the static `with` constructor, because it is the recommended form and matches our named-argument style. Existing builder code can stay, since the SDK provides both.